One throttled tool should not stop an entire search. Claude is told to respect the limit by holding off on an immediate retry, carry on with the remaining tools, and inform the user:

```
Note: [Source] is temporarily rate limited. Results below are from
[other sources]. You can retry in a few minutes to include [source].
```

If the limit interrupts a digest partway through its scan, the time range already covered is to be noted. These handling rules come from the source-management skill of Anthropic's Enterprise Search plugin.